**Which endpoints a GovCloud Bedrock connection uses without a base URL**

FIPS endpoints are what an Amazon Bedrock connection in AWS GovCloud uses when it has no base URL and the organization is managed in Anthropic's Enterprise Admin Console. Those same console-managed organizations gained the option of a base URL on Microsoft Foundry, Google Cloud's Agent Platform, Mantle and Amazon Bedrock connections. Both behaviors arrived in version 2.1.336 of Claude Code, Anthropic's terminal coding tool.